**Plus signs, spaces and held keys in browser use**

Punctuation decides how a keyboard string is read in Claude's browser use tool (`browser_toolset_20260801`). A plus sign joins a chord, as in `"ctrl+a"`; a space separates a sequence, as in `"Backspace Backspace"`; and `"Enter"` alone is a single key. All three forms fit the `text` input of `key`, whose `repeat` can be 1 to 100 and is 1 if omitted. Sustained pressure on a key or chord, for 0 to 30 seconds, is a different member, `hold_key`:

```json
{ "text": "shift", "duration": 2 }
```

Range checks belong in your own code.